**Checking which Agent Skills are available**

Before filling in the `skills` list of the `container` parameter on a Claude Messages API request, a developer may want to see which Agent Skills can be chosen. Anthropic's pre-built set includes `xlsx` and `pdf`, among others, and the API can report what is available. The listing request is sent without any beta header, and the endpoint is:

```
GET /v1/skills
```